**Zoom Meeting SDK on Electron: is there one sequence I follow for every call?**

The Zoom plugin's architecture guide for the Meeting SDK Electron wrapper gives what it calls a universal pattern, in four steps:

1. Get the service or controller.
2. Register the event callback or callbacks.
3. Invoke the async action.
4. Handle the callback result or error codes.

Note the order of the middle steps: callbacks are registered before the asynchronous action is invoked. The pattern reflects the wrapper's service + controller + event callback model. The guide is part of the partner-built Zoom plugin in Anthropic's knowledge-work-plugins GitHub repository.